**How to capture a plan from a Claude Agent SDK message stream in Python**

These steps follow the helpers in the Claude Cookbook chief of staff notebook (September 2025), which runs `claude-opus-5-5`. They apply to an agent started with `permission_mode="plan"`, the setting that asks for a plan and no execution.

1. Create three lists: one for text, one for content passed to the Write tool, and one for the file paths of those Write calls.
2. Pass each streamed message to `capture_message_content`. It gathers `block.text` from the blocks in `msg.content`, the parameters of Write tool calls, and `msg.result` when that final attribute exists and is not empty.
3. Recognize a Write call by three tests: `block.type` equals `"tool_use"`, `block.name` equals `"Write"`, and `block.input` is a dict. Put a `hasattr` check before each attribute read.

```python
def capture_message_content(msg, plan_content, write_tool_content, write_tool_paths):
    if hasattr(msg, "content"):
        for block in msg.content:
            if hasattr(block, "text"):
                plan_content.append(block.text)
            if hasattr(block, "type") and block.type == "tool_use":
                if hasattr(block, "name") and block.name == "Write":
                    if hasattr(block, "input") and isinstance(block.input, dict):
                        if "content" in block.input:
                            write_tool_content.append(block.input["content"])
                        if "file_path" in block.input:
                            write_tool_paths.append(block.input["file_path"])
    if hasattr(msg, "result") and msg.result:
        plan_content.append(msg.result)
```

4. After the stream ends, give the Write content to `extract_plan_from_write_tool`. It goes through the captured strings in order and stops at the first one that qualifies. A string qualifies if `extract_plan_from_xml`, a regex helper that returns the text inside `<plan>` tags when it exceeds 200 characters, finds a plan, or if the string itself is longer than the 500-character fallback.

```python
def extract_plan_from_write_tool(write_contents, min_fallback_length=500):
    for content in write_contents:
        plan = extract_plan_from_xml(content)
        if plan:
            return plan, "Write tool capture"
        if content and len(content.strip()) > min_fallback_length:
            return content.strip(), "Write tool capture (no XML tags)"
    return None, None
```